Team Chat Subscription is the webhook configuration a Zoom chatbot needs in order to show up in Team Chat. The Zoom plugin's Environment Setup guide, in Anthropic's knowledge-work-plugins repository, gives a critical warning that the bot will not appear there unless it is enabled. Two fields configure it: the Slash Command, which invokes the bot (for example `/mybot`), and the Bot Endpoint URL, which is the webhook endpoint (for example `https://yourdomain.com/webhook`).